**Building a compound search in Google Drive**

Several conditions can be expressed in one Google Drive API v3 search: `and` and `or` join terms, `not` negates one, and parentheses group them. Text values are written between single quotes, so a literal `'` or `\` inside a value needs a preceding `\`.

```
(name contains 'report' or starred = true) and trashed = false
```

As the google-drive-api skill in claude-tag-plugins documents, an expression of this kind is passed in the `q` parameter of `files.list`.